**Q: Is there a fixed list of asset classes in the drift table, and what goes in a cell when the target is missing?**

Only as a fallback. The `portfolio-rebalance-review` skill in Claude for Financial Advisors takes sleeve names, targets and bands from the IPS (investment policy statement) or model. When no such structure is on file, it uses a template with eight classes: US Large Cap Equity, US Small/Mid Cap, International Developed, Emerging Markets, Investment Grade Bonds, High Yield / Credit, Alternatives and Cash. The columns are Target %, Current %, Drift and $ Over/Under. No cell is left blank or guessed. A missing target or band reads "— pending target from advisor". Drift and $ Over/Under are computed only where both target and current weight are in hand; otherwise they read "— pending [what's missing]".